A help desk technician at a furniture distributor compared three laptops at the end of December 2026. They showed three different Claude Desktop versions: 20.3155.0, 20.3155.1 and 20.3155.2. She wanted to know whether the laptops behaved differently and where to read what had changed on each.

One set of release notes answered her question. Claude Desktop v20.3155.0 and v20.3155.1 were both published on 2026-12-24, and the notes of 20.3155.1 also cover 20.3155.0. Version 20.3155.2 followed on 2026-12-28 as an update to 20.3155.1, and the same notes apply to it too. All three versions bundled Claude Code 2.1.358, so the laptops carried the same Claude Code version. For any of the three, she read the entry for v20.3155.1.